**"Cost Optimization on the Claude API" and its eval requirement**

"Cost Optimization on the Claude API," a Claude Cookbook guide published August 9, 2026, says that anyone optimizing cost on their own Claude API workloads needs a robust eval suite. An eval suite is a set of test cases that scores how well a configuration performs the task. Its job during cost work is to catch severe quality regressions. The guide treats the pass rate measured in baseline runs as the constraint and cost as the quantity to minimize.